Two labeling mistakes get a computer use result rejected by the Claude API: sending it with no toolset label, or sending it with a label that differs from the one on the call it answers. Both are avoided by copying the label from each `tool_use` block onto the matching `tool_result`. For the member tools of `computer_toolset_20260801`, which are individual actions like `left_click` and `screenshot`, the label's value is `computer`, and the field that holds it is `toolset_name`.